**Will Claude Code in VS Code display equations properly, or am I stuck reading raw LaTeX?**

It renders them. Claude Code 2.1.301 (October 15, 2026) added LaTeX math rendering to Claude's responses in VS Code.

Both block and inline math are covered. For blocks, the release named `$$` and multi-line `\[ … \]`. For inline math, it named `$…$` and `\(…\)`. The addition was announced specifically for VS Code and concerns the math in Claude's responses. If formulas still show up as raw markup there, check that you are running 2.1.301 or a later version.